A retired schoolteacher is planning her first trip abroad in years and would rather describe the kind of outing she wants in ordinary sentences than work through the menus of a booking site. She already uses Claude and wonders whether something connects it to a catalog of guided outings. Viator fits that need. It is an app listed in the Claude marketplace on claude.com under the tagline "Book travel experiences around the world." The app lets people discover and book things to do by searching Viator's catalog of tours, attractions and experiences in natural language, which means plain everyday wording. To get it, she opens the listing at https://claude.com/marketplace/plugins/viator and selects "Add to Claude." She can then tell the app where she is going and what interests her.